An error tracker for a newsletter-drafting tool shows `model_does_not_support_mid_conversation_system` each time an editor changes the tone setting mid-draft. The developer suspects the fact-checking and headline helpers, which run on other models, and starts swapping them out. Nothing changes.

The helpers are the wrong place to look. In Claude Managed Agents (beta), this validation error means the API rejected a `system.message` event, the event that appends system-level context to a session, because the agent's primary model does not support mid-conversation system injection. The API does not check subagent models, since `system.message` lands on the primary thread only.

Two things follow for the newsletter tool. The model to verify is the primary one: it has to support `system.message` before the tone update is accepted. And because the event lands only on the primary thread, the tone update is not delivered to the subagents' threads.